For a spreadsheet add-in that untangles broken formulas, the developer wants to hand Claude a set number of tokens to reason with before each answer, the same number every time.

The Claude API setting that does this is extended thinking. A request sets `thinking.type` to `"enabled"` and fixes the thinking budget with `budget_tokens`, as in this Python SDK argument:

```python
thinking={"type": "enabled", "budget_tokens": 10000}
```

It is a deprecated setting meant for earlier models, so the add-in's model decides whether to use it. Claude Opus 4.5 and Claude Haiku 4.5 have only extended thinking. Claude Opus 4.6 and Claude Sonnet 4.6 accept it, but it is deprecated on them. Claude 4.7 and later models answer `"enabled"` with a 400 error. Where adaptive thinking exists, set the type to `"adaptive"` and control depth with `output_config.effort`.